**I'm in sales and I burn an hour digging into every prospect before we talk. Could Claude do that prep for me?**

Claude Cowork fits this. Cowork is where you brief Claude on a task, step away, and come back to results ready for your review, and sales teams can use it to research any account before the first call.

The example task to look at is account research. It produces a one-page brief covering two things: what changed at the account, and where you fit. You review that page before the call. Claude Academy has a 15-minute tutorial on it, "Using Claude Cowork for sales: research any account before the first call."